`examples/Anthropic.Examples.sln` is the solution that every example project in the Anthropic C# SDK (anthropics/anthropic-sdk-csharp) must be added to. `./scripts/build` compiles the examples through it, and `./scripts/lint` fails if a project under `examples/` is missing from it. Example projects target `net8.0` and should read credentials from the environment. CLAUDE.md notes that new user-facing helpers usually come with an example, and that since user documentation lives outside the repo, the pull request should say what needs documenting.